**Does CREparser Deal Review do anything with estoppels or CAM recs?**

It does. The Claude marketplace listing for CREparser Deal Review says the connector checks three kinds of lease-dependent documents: estoppel certificates, CAM (common area maintenance) reconciliations and tenant ledgers. Each of the three is checked against the leases it relies on. This work is listed in addition to the connector's reviews of rent rolls, T12 operating statements, offering memoranda and loans. Among its tools, estoppel_validate and estoppel_show carry the estoppel name, and cam_validate and cam_show carry the CAM name.